# Code review: enabling Claude Code agent teams for a scripted refactor

**The change.** A developer adds the block below to settings.json. The stated goal is to have a scripted job, which runs Claude Code with the `-p` flag, use an agent team (several Claude Code instances coordinated by a lead session) for a step-by-step refactor of one large file.

```json
{
  "env": {
    "CLAUDE_CODE_EXPERIMENTAL_AGENT_TEAMS": "1"
  }
}
```

**Comment 1: the setting is correct.** Agent teams are experimental and disabled by default, and setting `CLAUDE_CODE_EXPERIMENTAL_AGENT_TEAMS` to `1` is how they are enabled. The `env` block in settings.json works, and so does setting the variable in the shell environment.

**Comment 2: the job won't get a team.** Teammates can be spawned only in an interactive session. The `-p` flag puts Claude Code in non-interactive mode, a category that includes Agent SDK sessions, and Claude spawns no teammates there. A subagent that Claude names in that mode runs as an ordinary subagent even though agent teams are enabled.

**Comment 3: interactive sessions will behave differently.** The setting affects ordinary delegation too. Claude may give a subagent a name on its own, and with agent teams enabled a named subagent launches as a teammate. An interactive session that picks up this setting can therefore end up with a team nobody requested.

**Comment 4: the task doesn't fit.** Teams bring coordination overhead and use significantly more tokens than one session does. They work best when teammates operate independently, while this refactor is sequential and edits the same file throughout. A single session or subagents would be more effective.

**Verdict.** Remove the block and run the refactor in a single session.